**After a merger we have one team on Okta and another on Microsoft Entra ID. Can a single Claude apps gateway sign in both?**

Run two instances. To serve more than one OpenID Connect (OIDC) issuer, meaning more than one identity provider endpoint that authenticates your developers, you need a separate Claude apps gateway for each. Every gateway is its own deployment and reads its own config.

In your case, one instance would set `oidc.issuer` to the Okta issuer and the other to the Entra ID issuer. A developer who moves from one gateway to the other has to sign in again in Claude Code.